**Q: Our company runs several Claude Enterprise organizations and outside invites are switched off. Can I still share an artifact with a colleague in another one? Her name doesn't autocomplete.**

Yes, in beta on Enterprise, if the organizations share a parent organization and an Owner has turned on "Email invitations within your parent organization." It works even with "Email invitations outside your organization" off. Colleagues in other organizations aren't suggested as you type, so enter her full work address at a domain your company has verified. When only this setting allows invitations, the Invite option reads "Within your parent organization," and any other address is refused. If the steps fail, ask your admin whether the setting is on.